**Q: How did the riv2025 demo actually tell its agent to hold off until the stack was deployed? I'd like the exact wording if there is any.**

The wording lives in `claude_code.py` in the archived `riv2025-long-horizon-coding-agent-demo` repository, and it was changed in commit `3744400`. That file has an initial message and a continuation message for the agent. The initial message now says "WAIT for CI/CD deployment" and "Do NOT proceed until status=succeeded", which refers to the deploy-state that the agent polls in AWS SSM. The continuation message was simplified so that it has the agent check deploy-state and wire `VITE_API_URL`, the frontend's API address variable, if it is missing.